**Q: I haven't run the S&P Global funding-digest skill yet. What will I actually see on the slide, reading down the page?**

The funding-digest skill, from the S&P Global plugin in the anthropics/financial-services repository, lays out its one slide in five bands. At the top is a header reading "DEAL FLOW DIGEST" with the period, the sectors and the date. A row of four stat cards, each a large-number callout, comes next. Below the cards is a Key Takeaways section, where each line is paired with a company logo. A Top Deals table follows. The footer closes the slide with a source line and the AI disclaimer, whose text is "Analysis is AI-generated — please confirm all outputs".